A hiking trip planner validates each function call before running it. One weather request from Claude arrives with no place name, and the app currently throws the whole conversation away and makes the hiker start over.

The Claude API allows the conversation to continue. Answer the invalid `tool_use` block, which is Claude's request to run your function, with a `tool_result` block that names the problem and sets `is_error`:

```json
{
  "type": "tool_result",
  "tool_use_id": "toolu_01A09q90qw90lq917835lq9",
  "content": "Error: Missing required 'location' parameter",
  "is_error": true
}
```

Send it in the next `user` message. Claude can then repeat the call with the missing information filled in. Cap the retries in your loop, and during development consider more-detailed `description` values in the tool definition, since invalid calls usually reflect too little information.